Before running Terraform maintenance on a Google Cloud bucket for Enterprise Frontier Safeguards (beta) customer-owned storage, know which operations are ruled out, because tampering with the created resources can mean data loss or a bucket closed to Anthropic. Grants may not be tainted or replaced, so skip `terraform taint` and `terraform apply -replace=...` for them. Also leave `prevent_destroy` where it is in `customer-bucket-setup-gcs.tf`.